One rep on Amara's team at a cybersecurity reseller is excellent at researching a company before reaching out, but it costs him hours, and his colleagues have no way to repeat what he does. Amara wants a process the whole group can build and reuse.

That is one of the stated lessons of "Claude for Business Development Representatives", an on-demand webinar from Anthropic. It teaches how to create a repeatable workflow for a team by turning hours of manual account research into an outreach-ready workflow. A team can build it with the same Claude Cowork connectors and skills that the webinar has viewers set up for business development work. The speakers are John Albert (Sales Development at Anthropic) and Taylre Duarte (Head of Global Sales Development at Anthropic), who show workflows that Anthropic's business development team runs every week.